**Why a book-length prompt showed only 16 input tokens**

A Claude API request containing all of Pride and Prejudice reported just 16 `input_tokens` and 8 `output_tokens` in the Claude Cookbook prompt caching tutorial of August 14, 2024, using `claude-sonnet-4-5`. The novel had not gone missing from the count. An earlier call had already stored it through prompt caching, so this request was a cache hit, meaning it read the stored text instead of processing it again. Its 187,347 cached tokens appeared under a separate `usage` field, `cache_read_input_tokens`.

```
Input tokens: 16
Output tokens: 8
Cache read tokens: 187347
```